A recipe-sharing site wants Claude to read recipe collections that members submit as text files. The team's PHP project pinned its Anthropic dependency long ago, and the lead developer asks whether anything must be upgraded before adding uploads.

The version to check is 0.43.0. The Claude Files API, the feature for uploading a file and referencing it by ID in a message, has left beta, and PHP code uses it through `$client->files` without a beta header. That header-free usage needs Anthropic PHP SDK 0.43.0 or later. If the pinned version is lower, the team upgrades first and then writes:

```php
use Anthropic\Core\FileParam;

$file = $client->files->upload(
    file: FileParam::fromResource(fopen('recipes.txt', 'r'), contentType: 'text/plain'),
);
```

On 0.43.0 and up, the earlier `files-api-2025-04-14` header has no place in this request.